No beta header is needed for fast mode in Messages API requests to Claude Mythos 5.2, or to Claude Fable 5.2 on the Claude API. That differs from Claude Opus 5, whose research preview of the feature relies on `fast-mode-2026-02-01`; leaving that header on Claude Fable 5.2 requests does no harm. Two migration cases call for taking the feature out: agents in Claude Managed Agents, and any target model for which fast mode isn't listed as available. The setting to delete is `speed: "fast"`.